# On-call runbook: a session has reached its budget cap

**Scope:** Claude Managed Agents sessions that use async tools (beta, header `managed-agents-2026-04-01`). In these sessions the agent's scripts make tool calls. An open call is one that has no result yet, and some open calls wait on you for an answer.

**Step 1. Expect the cost to keep moving.** The cap blocks new calls only. Scripts and calls that were already open may carry on, and they increase the list cost until they finish. If you allow a waiting call now, it runs even though the session is at the cap.

**Step 2. Hold your answers until you check for paused scripts.** The server can pause scripts when the agent has a lot of unread output. At the cap, it ends those paused scripts as soon as no call on that thread is running or waiting on you. If you need them, raise the budget or remove it before any open call on the thread gets a result. Answering a waiting call comes after the budget change, never before it.

**Step 3. Read script errors in order.** The first call that a script attempts at the cap returns an error to the script. A script that tries again after that error is ended by the server, once the calls it already had open have results.

**Step 4. Look for threads that run only MCP Tasks.** An MCP Task is a long MCP tool call that the MCP server chose to run as a task. Where these are the only calls running on a thread, the server cancels them and ends their scripts. Every open call in those scripts is closed, including any you had not yet answered.